A school's IT coordinator, Ingrid, wants Claude to reach two services. The public bus-timetable feed uses an API key, and the learning platform signs people in through OAuth 2.0. She asks whether the login method changes what she has to build.

It does, according to the `build-mcp-server` skill in Anthropic's mcp-server-dev plugin, whose discovery questions for a Model Context Protocol (MCP) server include what auth the upstream service uses. A service with no auth or an API key is straightforward, which covers the timetable feed. A service using OAuth 2.0 needs a remote server that supports one of two auth flows, CIMD or DCR, and the skill prefers CIMD. A remote server suits OAuth because it can handle redirects, DCR and token storage. The details are in the skill's `references/auth.md`, which is where Ingrid's work on the learning platform connects.